Wen teaches a software engineering course and is preparing a slide on a plugin his students will use with Claude. A student asked at which moments the plugin acts without being called by name, and he wants to give the exact timing.

The plugin is SpecSheriff, listed in the Claude marketplace for keeping a specification, its tests and its code matched. Besides its skills, it includes three hooks, each tied to a different moment. SessionStart runs when a session starts. PreToolUse runs before a tool call. PostToolUse runs after a tool call. Wen's slide can lay these out as a timeline: SessionStart at the opening of the session, and then PreToolUse and PostToolUse on either side of a tool call, one ahead of it and one following it.